**One object for working directory, paths and skills**

An architecture studio drafts project specifications with Claude Managed Agents (beta), running tools in a self-hosted sandbox environment. The developer's notes list three separate chores: choose the folder where tools operate, decide which paths the file tools may touch, and fetch the session's skills. He expects to script each one.

In the Python, TypeScript and Go SDK helpers, `AgentToolContext` covers all three. It is the execution context for tool calls. It defines the working directory and the path policy, and it can download the session's skills.

`EnvironmentWorker`, the helper that handles polling, setup and tool runs end to end, manages the context automatically. With the lower-level session tool runner, he sets it up himself. In Python, with SDK client `client` and claimed work item `work`:

```python
from anthropic.lib.tools.agent_toolset import AgentToolContext

async with AgentToolContext(
    workdir="/workspace", client=client, session_id=work.data.id
) as env:
    ...
```